A debate coach wants to hand her practice session to an assistant for a while, remove a disruptive guest, and take control back later. The Zoom Video SDK for Web covers this with host controls on `VideoClient`, documented in the partner-built Zoom plugin's API reference for Claude. `makeHost(userId)` makes a user the host, `makeManager(userId)` makes a user a manager and `revokeManager(userId)` removes that role. `removeUser(userId)` removes someone from the session, and `changeName(name, userId?)` changes a display name. `reclaimHost()` takes the host role back, but it works only for the original host. Each method returns an `ExecutedResult`.

```typescript
client.makeHost(assistantId);
// later, in the coach's client
if (client.isOriginalHost()) client.reclaimHost();
```